What should a developer check when unsure how to hook a Claude ticket classifier into the company's support tooling? Check the APIs that the support ticketing system provides, because the integration approach depends on them. One candidate has the ticketing system trigger your routing service by sending webhook events. The other has your code pull the newest tickets on a schedule. These candidates are named push-based and pull-based, respectively.